A developer who wants Zoom meetings to run inside a native iOS app, using the Zoom Meeting SDK, has a dedicated skill for that job in the Zoom plugin for Claude. That plugin is partner-built and helps plan, build and debug Zoom integrations. It is published in the GitHub repository anthropics/knowledge-work-plugins, where the iOS skill is named `zoom-meeting-sdk-ios` and lives at the path `partner-built/zoom-plugin/skills/meeting-sdk/ios/SKILL.md`.